**Opening a VS Code session on claude.ai/code from Claude Code**

To open a VS Code session on claude.ai/code, Claude Code 2.1.251, released on August 28, 2026, offered a pill in the footer where a banner had been used before. The pill showed during the time Remote Control was on or had failed. It belonged to Remote Control, which users switched on or off by running `/remote-control`.